Li Wei supports an engineering office in Shanghai whose Microsoft 365 tenant runs on 21Vianet. Preparing to deploy Claude in Office, she starts hunting for the China-specific sign-in and mailbox endpoints she expects to type in.

She does not need them. The Claude Office add-in auto-detects a tenant's national cloud at sign-in, using the authority host that Office reports, and resolves the matching Microsoft Graph and Entra endpoints itself. Most sovereign tenants therefore need no cloud config.

What she must do is bring her own Entra app. Anthropic's multi-tenant app exists only in the commercial cloud, so GCC-High, DoD and 21Vianet tenants register an app in the Azure Government or 21Vianet portal and pass its ID as `graph_client_id=<your-app-guid>` to the manifest builder in the claude-for-msft-365-install plugin. DoD tenants additionally always need `graph_cloud=us-gov-dod`.